The completion response to `subscriptions/listen` tells a Model Context Protocol (MCP) client how its subscription ended. In specification version 2026-07-28, this is the JSON-RPC result that a server SHOULD send before closing a notification stream on its own initiative. A client that receives it knows the subscription closed cleanly. When the transport closes without it, the disconnect was unexpected, and the client MAY treat that as a trigger to reconnect.